Mei-Ling already has a LlamaIndex project in Python and wants Claude to do the reasoning. Her first idea was to write her own wrapper class that forwards prompts to the model and hands the replies back to LlamaIndex.

No wrapper is needed. LlamaIndex has an Anthropic integration, installed as `llama-index-llms-anthropic`, and the Claude Cookbook's ReAct agent tutorial from March 2024 uses it in two lines:

```python
from llama_index.llms.anthropic import Anthropic
llm = Anthropic(model="claude-opus-5-5")
```

The model string `claude-opus-5-5` selects Claude Opus 5.5. Note that this `Anthropic` class is imported from `llama_index.llms.anthropic`. The resulting `llm` object is what the tutorial assigns to `Settings.llm` and passes as `llm=llm` when creating agents. Her API key goes in the `ANTHROPIC_API_KEY` environment variable beforehand.